**Do I upload my CSV files and my Python tool functions to Anthropic when migrating to Managed Agents?**

The files, yes. The functions, no. In Claude Managed Agents (beta), local files that the agent reads are uploaded through the Files API and mounted on the session as `resources` (`Resources` in C# and Go).

Custom tool handlers keep running in your process. Your event loop waits for an `agent.custom_tool_use` event, runs the function and sends back the result:

```python
case "agent.custom_tool_use":
    result = get_weather(**event.input)
    client.beta.sessions.events.send(
        session.id,
        events=[
            {
                "type": "user.custom_tool_result",
                "custom_tool_use_id": event.id,
                "content": [{"type": "text", "text": result}],
            }
        ],
    )
```

Here `get_weather` is your own Python function, and this branch sits inside a `match event.type` block in the loop over the session's event stream.